**`oidc.userinfo_fallback`**

`userinfo_fallback` is a key in the `oidc` section of the Claude apps gateway's `gateway.yaml`, the section that describes your identity provider. With the value `true`, the gateway fills in a developer's email and groups from `/userinfo` when the id_token lacks them. The setting is required when the issuer is the Okta org server, since id_tokens from that server can omit both email and groups.

```yaml
oidc:
  issuer: https://example.okta.com
  client_id: 0oa1example2
  client_secret: ${OIDC_CLIENT_SECRET}
  userinfo_fallback: true
```